**An object where a string `error` was expected**

Code that calls `https://auth.claude.com/v1/oauth/revoke` in the Claude Platform OAuth beta may find `error` holding an object, or a body that isn't JSON. Only the status explains such a refusal. Repeated failed requests from your IP address bring `429`, and a processing failure brings `500`; retry both with backoff, and go to support or your account team if `500` continues. An overlong parameter brings `400`, which needs a corrected request and not a retry. An endpoint that Anthropic has turned off brings `501`: contact support or your account team instead of retrying.